**I read that the Claude Code CLI no longer waits on sandbox and MCP setup before it draws anything on screen. Did I get that right?**

Yes. Anthropic's changelog reported that Claude Code CLI startup became faster, and the stated cause is that sandbox and MCP setup no longer hold up the first frame, meaning the first thing the interface displays after launch. Those two setup steps used to delay it. Anthropic announced the startup improvement in the changelog entry titled "Claude Code's native downloads are smaller, and it uses less memory," which also covered the zstd compressed native binary and the move to loading code on demand.